The key management service behind a customer-managed key (CMEK) is AWS KMS, Google Cloud KMS, or Azure Key Vault, and it holds the key that Anthropic uses to encrypt a Claude Platform workspace's data. If that service can't be reached, the symptoms can lag: requests may succeed for up to an hour, and after that, requests to the workspace fail. Nobody is told about this event, so no email marks its start.